**Comparison: three Managed Agents webhooks that can signal a budget pause**

A Claude Managed Agents session can carry a budget, whose amount is expressed in cents ("500" is $5). On reaching it, the session pauses. Three webhook types can accompany that pause, and they differ in scope and in how much they prove.

| Webhook | Scope | Other causes |
|---|---|---|
| `session.budget_reached` | Session | None |
| `session.status_idled` | Session | Awaiting a tool approval, custom tool result or next message |
| `session.thread_idled` | Child (subagent) threads only | The subagent is waiting for input |

`session.budget_reached` is unambiguous but rare by design: each budget value triggers it once at most. It suits a one-time notice to whoever controls spending.

`session.status_idled` is broader and needs a second step. The thin payload gives no reason, and neither does the session object, which has no `stop_reason` field. The reason sits on the newest `session.status_idle` event in the session's event list. A `stop_reason` of `budget_reached` means new `user.message` events will get a 400 response until the budget is changed or removed, which is the only way to resume. This webhook is also an imperfect indicator of pending work: with async tools it might not fire for a call that waits on you.

`session.thread_idled` matters in multiagent sessions, where a coordinator delegates to subagent threads. A subagent stopped by the session's cap emits it. If the cap pauses the whole session, `session.status_idled` is sent too, and the stream's `session.status_idle` event reports `stop_reason: budget_reached`. That changes when some other thread is waiting on a tool ask. The ask outranks the cap at the session level, so a thread may be held by the budget while the session-level reason says something else.